**Worked example: two tickets for a Claude apps gateway administrator**

An administrator runs a Claude apps gateway, through which developers sign in to Claude Code. Two reports arrive on the same morning.

*Ticket one.* The administrator replaced the gateway's JWT secret the day before. A developer now starts `claude` and sees `Cloud gateway session expired — run /login to reconnect.` The gateway no longer accepts the session saved on her machine, so Claude Code opened signed out of it. An expired session that can't be renewed produces the same line, at startup or in the middle of a session. She runs `/login`, completes the browser sign-in, and the ticket closes.

*Ticket two.* Another developer has signed in three times and still gets:

```text
Gateway refused the request · signing in again won't change this — check with your gateway administrator · API Error: 403 ...
```

This is a refusal by the gateway or by the upstream behind it, and a fresh sign-in has no effect on it. The administrator asks for the whole line, because the text after `API Error:` carries the refusal that the gateway returned, and then looks up the request.

Two origins need checking. An access control rule on the gateway returns a 403 that the audit log records together with its reason. An authorization denial from the upstream is passed through by the gateway.

A teammate on an older build reports only `Please run /login`. Before v2.1.273, Claude Code showed that generic text, or `Failed to authenticate`, for a 403 on a gateway session, and signing in again didn't clear it. The administrator therefore looks up that request as well.